**Q: Finance asked me for "the price" of a Claude model and I can't find a single number. What should I send them?**

Send five numbers, because Anthropic lists five rates for each Claude model. They are quoted in US dollars per MTok, which is short for million tokens, so $5 / MTok means $5 for every million tokens. The five rates are:

- **Base input tokens:** the model's base input price.
- **5-minute cache writes:** writing a prompt prefix to the 5-minute prompt cache.
- **1-hour cache writes:** writing a prompt prefix to the 1-hour prompt cache.
- **Cache hits and refreshes:** reading a prompt prefix from the cache, which refreshes it as well.
- **Output tokens:** the price of the model's output.

Claude Opus 4.8, for example, lists $5, $6.25, $10, $0.50 and $25 / MTok in that order.